**My JWT library accepts whatever algorithm the token names**

During a code review of a recruiting connector, Andre notices that the token validator has no algorithm restriction and never looks at the token's type header.

The connector supports Enterprise Managed Auth, available on Claude Team and Enterprise plans, where Claude presents a signed JWT called an identity assertion. Two of the required checks apply here.

**Signature:** it must verify against a key from the issuer's key set. ES256 and RS256 are accepted. Every other `alg` is rejected, including `none` and HMAC algorithms such as HS256.

**Type:** the `typ` header must be `oauth-id-jag+jwt`. If the library doesn't check it, the developer does.

An acceptable header includes fields like these:

```json
{ "alg": "ES256", "typ": "oauth-id-jag+jwt" }
```

Andre limits the library to the two algorithms, adds the `typ` comparison, and returns `invalid_grant` when either check fails.